`search-documents-skill` is the Search Documents skill in the UKG Anywhere plugin for Claude. It answers questions about the user's own company policies, procedures and workplace guidance in UKG, and its answers come from the company's policies and published documents. Listed topics include leave and PTO (paid time off) rules, benefits, holidays, expenses, travel, onboarding and IT how-to.